**Batch API: who it suits and who it fails**

Batch API use on Claude Platform depends on one condition: nobody is waiting on the response. Batch processing counts as a free win in Claude API cost optimization, because it lowers what you pay without lowering output quality. What it adds is latency, more than any other cost lever. That delay is harmless for background work, but it makes the Batch API the wrong choice for any request where a user is waiting for the answer.